According to `bar-prep-questions`, a skill in the law-student plugin of Anthropic's claude-for-legal repository, the NextGen Bar Exam no longer tests several subjects independently. The ones it names include Trusts & Estates, Family Law, Conflict of Laws and Secured Transactions. The skill adds a qualification: some underlying concepts from these areas may still turn up inside integrated "foundational concepts and skills" questions. They are not, however, standalone tested subjects the way they were on the MEE, a part of the traditional Uniform Bar Exam.